To make a new tunnel on the Claude platform, a developer sends `POST /v1/tunnels`, the Tunnels API endpoint named Create Tunnel. Seeing the tunnels that exist takes `GET /v1/tunnels`, which is named List Tunnels. Neither path includes a tunnel identifier. Each of these calls needs the header `anthropic-beta: mcp-tunnels-2026-06-22`. Anthropic offers both as part of a research preview, so they can change with no deprecation period.